**Q: Separate parser or billing logic needed for budget-based thinking on Claude Opus 4.5?**

No. Extended thinking, where a Messages API request sets `thinking` to `{"type": "enabled"}` with `budget_tokens`, has no special rules of its own for these areas. Thinking blocks, summaries, signatures and billing all work the way they do for all thinking on Claude.

What sets the feature apart is the per-request token budget and the fact that Claude Opus 4.5 thinks at the start of each assistant turn when it's on. Keep in mind that the setting is deprecated: Claude 4.7 and later models reject it with a 400 error, and adaptive thinking is the recommended alternative.